**Two ideas for my Claude API wrapper: stamp `cache_control` on every content block, and copy Claude's earlier thinking block into the next user turn as a reminder. Any problems?**

Both ideas end in a 400 error once thinking blocks are involved. The API rejects `cache_control` on a thinking block, so a helper that marks every block has to skip those. It also rejects a thinking block placed in a `user` message.

The second idea isn't needed anyway. Thinking blocks travel in the assistant message: add the response's `content` to `messages` unchanged as one assistant message, and the API uses each block's signature to restore the reasoning on later requests.